High-quality SDK support and good compatibility across many execution environments, such as MCPB, are the first reasons given for writing a Model Context Protocol (MCP) server in TypeScript. Another stated reason is that TypeScript's broad usage, static typing and good linting tools benefit AI models, which are described as good at generating code in it. The recommendation and its reasoning come from Anthropic's mcp-builder skill, which also covers Python servers but marks TypeScript as the recommended choice.